Jonah, a volunteer youth soccer coach, has read about sharing work with AI but has never tried it, and he doesn't want his first attempt to be a huge project. The exercise in the lesson "A closer look at Delegation," part of Claude Academy's AI Fluency Framework Foundations course, is sized for him. Delegation is deciding which work to do yourself and which to do with or hand to AI. The exercise asks him to pick a fairly small task from work or personal life, such as drafting an email, outlining a presentation, or planning a meeting or event. Jonah chooses the end-of-season parents' meeting. He starts a conversation with Claude, shares the task, and then works with Claude to create a simple delegation plan, meaning a division of the work that uses both his strengths and the AI's strengths.